Seeing the word "weak" beside a supplier's claim, Ingrid, the general counsel of a brewery, wonders whether she can treat the question as settled. The memo in front of her was generated by `/demand-received`, a skill in the litigation-legal plugin of Anthropic's claude-for-legal repository, and its template answers her with a banner: "READ FOR TRIAGE, NOT OPINION."

The document is an intake scan and an options analysis, not a legal merit opinion, and every merit call belongs to counsel. The triage rating, one of substantial, debatable, weak or frivolous, supports the decision on how to route the demand and is flagged `[SME VERIFY: counsel to confirm before relying on this]`. The A/B/C/D response recommendation is flagged `[SME VERIFY: counsel to confirm before executing]`. Each authority the sender cites is flagged `[SME VERIFY: applicability / currency / jurisdiction]` and is not to be relied on without an independent check.